Getting short vertical clips out of a long recording involves picking the strongest moments, cutting them, adding captions and applying speaker cropping. A user working in Claude can request all of that through one marketplace plugin. That plugin is Descript, a video and podcast editor directed from Claude, whose listing describes this as making social clips.